A developer at a commercial real-estate firm treats connecting the company's own bucket as plumbing that needs no follow-up. The bucket is for safeguards on a lease-analysis tool, and she has assigned nobody to it after launch.

Customer-owned storage for Enterprise Frontier Safeguards (EFS, in beta) on Claude Platform brings ongoing duties. It needs Anthropic Human Review off, so people at the firm must review Safety Cases. It can also permanently turn on Access Transparency, which records Anthropic personnel access to the data that it covers. The bucket should be planned for use with one Anthropic organization only.

The step is only partly reversible. The firm can change the bucket or stop using it, but stopping takes the workspace off EFS. Before connecting, she should name the reviewers and reserve the bucket for a single organization.